**How to monitor a role-by-role rollout of the unified Claude experience**

These steps are for Claude Enterprise admins enabling the new unified Claude experience, the merged chat and Cowork product labeled Chat and Cowork unified, for some roles ahead of others.

1. **Expect three lines in your reports.** Usage is assigned member by member, according to whether the person has access when the usage happens. During a staged rollout, one day's report can therefore show Chat, Cowork, and Chat and Cowork unified side by side.

2. **Select the product in the analytics dashboard charts.** Pick "Chat and Cowork unified" in Active users or Active members to follow adoption, and in Total spend or Spend by model to follow cost.

3. **Look at individuals.** On the Overview page, the See all members table includes a column named "Messages in Chat and Cowork unified".

4. **Skip two cards for now.** Top connectors and Top skills do not yet include the unified experience.

5. **Run a smart report on it.** At the point where you choose the products for the report, select "Chat and Cowork unified".

6. **Tell pilot members where to look.** Anyone with a usage-based seat can see personal usage on their usage page, where it is listed as Chat and Cowork unified.

7. **Restrict models for a role if needed.** Efficient mode limits members to Sonnet and Haiku models in the unified experience. An owner can enable it for a specific custom role from that role's Models tab, or for the entire organization from the Models page.